A proxy tweak goes wrong on a ski resort's lift-maintenance assistant, and the on-call engineer reaches for his usual fix: return the Helm deployment to last month's known-good revision. A colleague stops him, because the credentials were swapped a week ago.

The assistant depends on an MCP tunnel in Claude Enterprise. Its tunnel client reads a connect token from the Kubernetes Secret named in the Helm value `tunnel.connectTokenSecret`. During the swap, the team stored a new token in a new Secret and set the new name there, and an Owner then revoked the old token.

Last month's revision still names the old Secret, which holds the revoked token. After revocation, an install must not be rolled back to any revision that names an old Secret. The engineer checks `tunnel.connectTokenSecret` in each candidate revision and rules out every one that carries the old name.